A Code session that is still present in Claude Desktop after its retention period has ended may be one whose conversation history couldn't be cleaned up. In that case the app holds on to the session and makes another attempt roughly a day afterwards, with an app restart bringing the attempt forward. Claude Desktop v18.19841.1, dated 2026-12-01, brought this behavior to session retention in third-party (3P) deployments.